**Is there a `trace` log level? And what's the drain time if I set nothing?**

*Debugging the MCP tunnel proxy and about to restart it under traffic.*

There is no `trace` among the choices. The `log_level` field of the MCP tunnel proxy controls logging verbosity and accepts `debug`, `info`, `warn` or `error`, with `info` as the default. For troubleshooting, set:

```yaml
log_level: debug
```

The drain time comes from `shutdown_timeout`, which is how long the proxy waits for in-flight requests during graceful shutdown. It defaults to `30s`, so an unconfigured proxy gives running requests 30 seconds. Set a longer value if your requests need more time to finish. The proxy is part of MCP tunnels on Claude Platform, which are in research preview.